When the forecast shows too little cash for payroll, overdue invoices are the place to look for money. Given the size of the shortfall and its date, the `invoice-chase` skill ranks those invoices and drafts one reminder apiece, routing invoices issued through PayPal to a PayPal send queue and all others to mail drafts. Every reminder remains a draft until the owner approves it individually or names a batch. This work makes up Step 2 of plan-payroll in Anthropic's Small Business plugin.